A plant-care app answers questions about drooping ferns with Claude. Its developer already keeps test conversations out of git, yet the results page and other generated files still appear as changes whenever she measures quality again.

Her ignore list is incomplete. For an eval (inputs, a runner and a grader) built with the claude-api skill's `/claude-api build-eval` command, the recommended `.gitignore` has four entries:

```
**/traces/
report.html
state.json
trajectory/
```

The first line covers the transcripts stored under `.claude/hillclimb/<flow>/`. The other three, `report.html`, `state.json` and `trajectory/`, finish the job of keeping derived and bulk output out of the repository. `report.html` is the rendered results viewer, and a teammate can regenerate it by running the report builder with `node` on the flow directory. With all four lines in place, she commits the runner, the inputs, the grader and what remains of `.claude/hillclimb/<flow>/`.